**Claude answers my test call, so my Idira SWA federation must be working, right? The Authentication events tab is empty, but I assume it's fine.**

That reply doesn't prove it. If Claude responds and the Claude Console's **Authentication events** tab shows no Workload Identity Federation exchange, the Anthropic SDK authenticated with some other credential instead of the JWT-SVID token from Idira Secure Workload Access (SWA). Clear the two variables below and repeat the call:

```bash
unset ANTHROPIC_API_KEY ANTHROPIC_AUTH_TOKEN
```

With the spiffe-helper token file setup, success means both a reply from Claude and a successful exchange on that tab.